**The one route under `complianceReviewCases.update`**

`complianceReviewCases.update` is the only compliance permission on Claude Models on Google Cloud (Anthropic managed) that is not a `get` or `list`. It maps to a single Safety Cases API route:

```
POST /v1/compliance/review/cases/{id}/respond
```

Calling it submits a response to the Safety Case identified by `{id}`, and that response closes the case. The permission applies to every workspace in the organization and, among predefined roles, ships only in `roles/claude.admin`.